Finding and reading mail in a Titan business email account is handled for Claude by a group of named tools. Searching has `searchMsgs` and `searchThreads`. Tools named for messages and threads are `getMsgBody`, `getThreads` and `getThreadMsgs`; those named for folders are `getFolders` and `getFolderMsgs`; and those named for labels are `getLabels`, `getLabelMsgs` and `getLabelThreads`. All ten belong to the Titan Email plugin in the Claude marketplace.